**Q: We run a backend job that has to authenticate to an MCP server with nobody around to sign in. What handles that case?**

Use the OAuth Client Credentials extension of the Model Context Protocol (MCP). Its identifier is `io.modelcontextprotocol/oauth-client-credentials`, and it provides machine-to-machine auth without an interactive user login, which matches an unattended job.

Two conditions matter. First, it is an opt-in extension: your job's MCP client uses it only if both that client and the server declare support in the `extensions` field of their capabilities. Second, support for this auth extension is tracked separately from the core MCP authorization features. For the latest implementation status, check the extension's specification and the `modelcontextprotocol/ext-auth` repository on GitHub.